Dev, a site reliability engineer on a Mac, keeps one login to a build server open all day so that later logins reuse it. In Claude Desktop's terminal for an SSH session on that server, he finds that his forwarded ports and key agent are still available.

His setup is a shared connection, `ControlMaster` with `ControlPath`. Claude Desktop v4.16336.0 or later leaves forwarding settings off in its terminal and for commands that start with `!`. On macOS or Linux, though, a terminal or `!` command that joins the user's shared `ssh` connection keeps whatever that connection forwards.

Ending the forwarding takes two steps. First, Dev removes the settings that turn it on for that host from the SSH config on his own computer. Then he runs:

```bash
ssh -O exit <host>
```

The command closes the shared connection and everything that uses it, so other work riding on that connection ends too.